**`anthropic_beta_tunnel` (Terraform data source)**

`anthropic_beta_tunnel` is a data source in the Anthropic Terraform provider, whose only official source address is `anthropics/anthropic`. It represents an MCP tunnel, a connection that lets Anthropic reach MCP servers located inside a private network. A configuration looks up a tunnel by its ID and then reads its attributes. The provider is in public beta, so breaking changes may require configuration updates.

```hcl
data "anthropic_beta_tunnel" "example" {
  tunnel_id = "tnl_..."
}
```